**Where a generated trial protocol describes its safety measurements**

A clinical trial protocol has to say how participants' safety will be measured: which lab tests are run, what imaging is done, how physical exams and vital signs are taken, which disease-specific measures apply, and how assessment quality is controlled. ECG and cardiac testing are added when a study needs them. In Anthropic's anthropics/healthcare repository, these topics make up Section 8.2, Safety and Other Assessments, with a target of roughly 200 lines. Claude drafts it during Step 4, "Clinical Protocol Operations and Statistics," of the clinical-trial-protocol skill in the healthcare plugin.